A wealth manager has both a portfolio platform and the firm that holds client assets linked, and her client keeps some money elsewhere too. When asked to pick one source for the review, she would like Claude to choose for her.

The portfolio-rebalance-review skill in Anthropic's Claude for Financial Advisors plugin doesn't let it. When a custodian, such as Schwab, is one of the systems in the question about which is the household's book of record, Claude is told to say what each system gives and to recommend neither. The skill also spells out the custodian's limit. A custodian's figures cover only the accounts it holds, so a household with accounts elsewhere gets partial totals from it. The manager makes the choice, and the review pulls holdings and performance only from the system she names.